# How async calls persist as a conversation changes

An async call on the Claude Messages API is a custom tool call whose first `tool_result` has `status: "running"` and whose output arrives in late results. The API reads the call's state only from the conversation, so features that reshape the conversation have specific rules for such calls.

Context editing is supported, and it passes over them. The `clear_tool_uses_20250919` edit keeps each async call and all of its results, including after the call has ended. One consequence is that the prompt can remain above the default `input_tokens` trigger. Each ordinary result that follows may then push out an older one and invalidate the prompt cache again. Setting `clear_at_least` turns these repeated clearings into larger batches.

Mid-conversation tool changes are supported too. A custom tool introduced by a `tool_addition` block can have async calls. When a `tool_removal` block withdraws a tool, a call already made to it continues to accept late results. The wait tool, which Claude calls when it can only wait, has a stricter rule: in any request with a running or late result, it must be available after the last message, or the API returns a 400 error.

Tool changes interact with threshold compaction through the `compact_20260112` edit. A `compaction` block with `null` content holds no summary and is ignored, so the original messages must stay. When a later block does carry a summary and no call was running at it, all messages before it may be dropped. Doing so reverses every `tool_addition` and `tool_removal` among them.

Token counting shows what all of this adds up to. It applies the rules of a Messages request and includes the wait tool, the short text that the API adds to results, and any call that Claude still receives after a summary.